Every Friday a deputy general counsel writes to five law firms asking where each case stands, and he would like those emails drafted for him. The groundwork happens during setup of the litigation-legal plugin in Anthropic's claude-for-legal repository. On the in-house path, the `/cold-start-interview` skill's Landscape pillar instructs Claude to record the outside counsel bench: the firms, their lead partners, the matter type each handles, the rate posture and the status of each engagement letter. It also directs Claude to ask for the company's outside counsel guidelines as a seed document, meaning an existing file shared during the interview. This step is allotted two to three minutes. The bench matters later because it feeds the `/oc-status` skill, which drafts weekly status requests to those same firms.